Whether a device study needs FDA IDE (Investigational Device Exemption) approval depends on its risk category, as Anthropic's clinical-trial-protocol skill describes it. Approval by an institutional review board (IRB) is needed in both categories. For a Non-Significant Risk (NSR) device it is the only approval listed, while a Significant Risk (SR) device needs the FDA's IDE approval in addition. The skill does not issue either approval itself. This rule closes Step 2A.4, IDE Risk Determination, in the skill's research reference within anthropics/healthcare.